**Q: When we move our agent to a newer model, do the existing skills just carry over, or does the single-agent-loop-kit suggest rechecking them?**

They get rechecked. The "Retiring things" part of the `CONTRIBUTING-skills.md` template in anthropics/single-agent-loop-kit says that at every model upgrade, each owner reruns the with-and-without test for their skills. That is the comparison a skill first had to pass before review: it is tested with the skill and without it, and the score must be better with it. Skills that no longer help are deleted. The work falls to each skill's owner, and in this template skills belong to domain teams, each with one named person responsible.